Whether an important action matches what the user actually intended is assessed by an automated check that runs separately, outside the model. Anthropic does not rely on it alone, noting that hidden text on a page can attempt to influence the result, so it is only one of several safeguards. The check began as the auto mode classifier in Claude Code. Anthropic extended that classifier for Claude Duet, its agent that works on a user's behalf while they are away.